An employment counsel at a software company learns on a Monday that sales wants someone based in a country where the company has never employed anyone. She needs an organized way to begin.

The employment-legal plugin in Anthropic's claude-for-legal GitHub repository includes a skill for this, `expansion-kickoff`, which starts an international expansion project for a new country. It does five things: gathers intake, runs EOR (employer of record) vs. entity framing, drafts cross-functional questions, surfaces country-specific flags, and creates a persistent tracker. She starts it with the country name:

```
/employment-legal:expansion-kickoff Germany
```

The plugin's README states that every output is a draft for attorney review, not a legal conclusion. The skill does the preparatory work, and she reviews, verifies and decides.